An app with an interactive user interface that runs on several major Model Context Protocol (MCP) hosts, with no changes made for any of them, is one outcome by which a community group measures its work. A second outcome is broader: the extension becoming the standard UI layer of the agentic web. These two goals are among the success criteria of the MCP Apps Working Group.